A field technician's tablet app follows an agent that orders replacement parts, and its connection drops often. The developer saves the last event read and resumes from that point after each drop. Now and then a parts order is never answered, with no error anywhere.

The bookmark is the cause. In a Claude Managed Agents session with async tools (beta, header `managed-agents-2026-04-01`), an event can become readable later than an event that follows it. A client that resumes from the last event it read can therefore pass over an earlier event that wasn't readable yet. To find the calls that still wait after a reconnect, the client first lists the session's threads and then lists the events of each thread from the start. Those full lists are the basis for deciding which calls need an answer.